Finished agent conversations accumulate at a home-repair marketplace, and a developer writes a housekeeping job that finds old ones, sets some aside and removes the rest. The job should never start a new conversation. Claude Platform on AWS offers six IAM actions for sessions under the `aws-external-anthropic` prefix, which makes this split possible. The job gets `ListSessions` for `GET /v1/sessions`, `ArchiveSession` for `POST /v1/sessions/{id}/archive`, and `DeleteSession` for `DELETE /v1/sessions/{id}`. It does not get `CreateSession`, the action behind `POST /v1/sessions`. The other two actions are `GetSession`, which reads a session along with its events, resources and threads, and `UpdateSession`, which writes to an existing session. The job needs `GetSession` only if it inspects a session before acting.